**Why a 9:00 AM task starts a few minutes late**

A daily task set for 9:00 AM in Claude Code Desktop begins a few minutes after 9:00, and it is late by the same amount each day. This is expected behavior for local scheduled tasks. Desktop spreads out API traffic by giving each task a small, deterministic delay, so the offset for one task does not vary between runs.